Labeling cell types in CITE-seq data (RNA plus surface proteins) draws on both RNA and protein markers in the scvi-tools skill of Anthropic's Bio-Research plugin. On the RNA side, its totalVI reference identifies T cells by CD3D and CD3E, CD4 T cells by CD4, and CD8 T cells by CD8A and CD8B. B cells are marked by CD19 and MS4A1, and monocytes by CD14 and LYZ. These pairings are stored in a Python dictionary called `rna_markers`, with entries such as `'B cells': ['CD19', 'MS4A1']` and `'Monocytes': ['CD14', 'LYZ']`.